An operations engineer at a logistics firm has been starting an agent by hand each morning: he picks where it runs, supplies its access secrets, types the opening instruction and watches the clock so that he starts it on time. He wants one thing that holds all of those settings together so the agent can work without him.

In Claude Managed Agents, a beta on the Claude API, that thing is a deployment. A deployment is a configured instance of an agent. It binds the agent to everything needed to run it autonomously: an environment, credentials, initial events and, optionally, a schedule. His morning routine maps onto those parts, with the typed instruction becoming an initial event and the clock-watching becoming the schedule. Each deployment has its own identifier, which calls such as `POST /v1/deployments/{deployment_id}/pause` use to address it.